Claude Tag, Anthropic's beta product that brings Claude into Slack as a teammate, answers payer-rules questions for engineers at Medallion. When an engineer asks such a question in Slack, Claude Tag draws on three kinds of material: past expert responses, historical data, and unstructured internal resources. Anthropic's September 14, 2026 article says this breaks the knowledge silo, because the expertise accumulates in the channel instead of in one person's head.